The operations lead at a small startup lists her organization's Claude keys and notices that the admin keys she knows exist are nowhere in the output.

That is expected behavior. On the Claude API's List API Keys endpoint (`GET /v1/organizations/api_keys`, in beta), admin API keys are left out unless the request asks for them. The way to ask is the `key_types[]` query parameter, which filters by type of key and takes an array of `BetaAPIKeyType` values. Four are accepted: `"legacy_admin"`, `"legacy_workspace"`, `"service_account"` and `"user"`.

```bash
curl -G https://api.anthropic.com/v1/organizations/api_keys \
    --data-urlencode 'key_types[]=legacy_admin' \
    -H 'anthropic-version: 2026-10-21' \
    -H "Authorization: Bearer $ANTHROPIC_API_KEY"
```

The same parameter narrows the list to another type, such as `service_account`, when she wants only those keys.